# Help-desk questions about Claude Code plugin marketplaces

A marketplace is a catalog that Claude Code installs plugins from. These answers cover who can fix which failure and how.

**An install failed with `An npm plugin source must name a registry package`. Can I fix it as the person installing?**
No. The marketplace's owner has to edit the plugin's entry, either by changing `package` to an accepted value or by moving to a `github`, `url`, or `git-subdir` source. Report the message to that owner.

**`claude plugin list` says my marketplace `is added but ignored`. What is the usual repair?**
Follow the fix printed in the message. Generally you run this in your shell:

```shell
claude plugin marketplace remove <name>
```

Then add the marketplace again from a supported source or a local path. Removal uninstalls the marketplace's plugins, so reinstall them afterward.

**Our marketplace is on a network share, and our repository declares it in `.claude/settings.json`. Why is it still ignored?**
Repository files don't count for this, neither `.claude/settings.json` nor `.claude/settings.local.json`. A network location is trusted only when the `extraKnownMarketplaces` declaration is in user or managed settings.

**A colleague sees `Marketplace <name> not found` for a marketplace they did add. Is that the same problem?**
It can be, on a version before v2.1.286. Those versions printed that line from `claude plugin list` for an ignored marketplace, showed `Marketplace "<name>" is registered but was refused (see the debug log)` on the `/plugin` **Errors** tab, and wrote the reason only to the debug log. Version v2.1.286 itself used other wording for reasons and fixes, such as `Its recorded location is network-shaped or unclassifiable (never probed)`.